**`--settings <file>` for `claude remote-control`**

`--settings <file>` is an option that Claude Code 2.1.321 added to the `claude remote-control` command. It takes a settings file and applies it to every session that the command starts.

```bash
claude remote-control --settings <file>
```

There is one condition to know before editing that file. If the file changes, no new session starts until `claude remote-control` is restarted.